**Changing what a Claude Tag routine covers**

A Claude Tag routine is standing work that Claude performs on a schedule in a team's channel, such as a weekly status digest. Its coverage can be edited after setup. Anyone in the channel can describe the change in a message, for instance by naming another channel or tool for the digest to read. Claude applies the change starting with the routine's next run.